# Tracing `last_results` step by step (Claude async tools, Python)

Two small helpers manage `messages` in Anthropic's Python async tool loop for the Claude Messages API. Async tools answer a slow call with a running result first and a *late result* once the work ends.

```python
last_results: dict[str, ToolResultBlockParam] = {}


def add_response(content: list[ContentBlock]) -> None:
    if content:
        messages.append({"role": "assistant", "content": content})
        last_results.clear()


def add_results(results: list[ToolResultBlockParam]) -> None:
    if last_results:
        messages.pop()
    for result in results:
        last_results[result["tool_use_id"]] = result
    messages.append({"role": "user", "content": list(last_results.values())})
```

In this trace, A and B are placeholders for `tool_use_id` values.

1. A response calls the slow tool (A). Its content isn't empty, so it's appended and the dict is cleared. `add_results` pops nothing and appends a `user` message with A's running result.
2. The next response is empty. `add_response` skips it, the dict still holds A, and the loop continues.
3. A finishes. No response follows the last results, so `add_results` pops that message, overwrites entry A, and appends the rebuilt message. The final result has replaced the running one.

Suppose step 2 had been a call to a quick tool (B) and A was already finished. That response would be stored and the dict cleared, so the results would go in a new `user` message. B's first result and A's late result would share it, in that order: the loop calls `add_results([*first_results, *late_results])`.

The merge in step 3 also happens at shutdown. If an error or an early-stopped response halts the loop before a response is stored, the results that end the running calls join the last results message.